**Picking fields for a ticket search result**

A ticket search that you built for a Claude Managed Agents (beta) agent might have dozens of fields per ticket. If Claude's next move depends only on title and status, send those two plus a stable handle, for example a slug or a UUID, in place of an opaque internal reference. Everything beyond that consumes context and buries the useful part. The design goal for custom tool responses is to return only high-signal information.